**Decide who may use the bundle before attaching it (Claude Tag)**

Should Slack guests or a partner company's people be able to have Claude use every item in a bundle? That question comes first when a federated connection fails in their channel. When the answer is no, move the request to an unshared channel without guests; do the same where federated connections can't work for Claude at all. Only a yes justifies attaching the Claude Tag bundle the way guest and Slack Connect channels require. After attaching it, start a new thread and repeat the request.